Marisol runs product for a small company that sells booking software to yoga studios. Her team has twenty ideas for a waitlist feature and no agreement on which belong in the first release.

The write-spec skill, part of the product-management plugin in Anthropic's knowledge-work-plugins repository, writes a product requirements document (PRD) that sorts requirements into three tiers. Must-Have (P0) items form the minimum viable version, and the feature cannot ship without them. Nice-to-Have (P1) items significantly improve the experience, but the core use case works without them, and they often become fast follow-ups after launch. Future Considerations (P2) are explicitly out of scope for v1. They still get written down, because documenting them prevents accidental architectural decisions that would make them hard to build later.

Marisol starts the skill with her idea as the argument:

```
/write-spec waitlist for full classes
```